Up to 100 connected GitHub accounts can be searched for repositories, and private repositories beyond the first 5,000 of a GitHub App install can be found, after an improvement listed under Claude Code 2.1.302. That release's notes also describe a new layout for Claude's access, split among tabs called Bundles, Connectors, Skills and plugins, and Channels. Both changes belong to the admin settings of Claude Tag.